**It worked in one command and failed in the next**

A crossword-construction tool keeps its prompts as text files. The developer, calling the Claude API through Anthropic's `ant` CLI, sees a file's contents arrive in one request and only its name arrive in another.

`ant` expands `@path` file references in two places: a stdin body and a structured flag value, meaning a flag given relaxed YAML or JSON. There, a quoted string such as `"@./prompt.txt"` is replaced by the file's contents.

```sh
ant beta:agents create --name "Clue Writer" --model '{id: claude-sonnet-5-6}' <<'YAML'
system: "@./prompt.txt"
YAML
```

Plain scalar flags do not expand it reliably; `--system` on `beta:agents` sends it as written. A stdin body has an exception too: some nullable strings inside an object, such as `agent.system` on `beta:sessions create`, receive the path as text.